**Request order in the Zoom plugin's `/webhooks/zoom` handler**

The `/webhooks/zoom` route in the meeting-events example of the partner-built Zoom plugin (anthropics/knowledge-work-plugins) handles each request in three ordered steps. It first answers Zoom's URL validation challenge, next verifies the webhook signature, and finally dispatches the meeting event to its handler.

```javascript
// 1. Handle URL validation challenge
if (req.body.event === 'endpoint.url_validation') {
  return handleUrlValidation(req, res, WEBHOOK_SECRET);
}

// 2. Verify webhook signature
if (!verifyWebhookSignature(req, WEBHOOK_SECRET)) {
  console.error('Invalid webhook signature');
  return res.status(401).send('Invalid signature');
}

// 3. Process meeting events
const { event, payload } = req.body;
```